Four parts of the `/claude-api build-eval` tooling follow a single number for a Claude app: `--verify`, the trajectory file, the lite report and the Summary tab. Which number that is depends on ordering. The report looks through the `metrics` list in `_state.json` for the earliest entry marked `kind: "binary"` and falls back to the list's opening entry if it finds none. A constant format check in that position would tell the user nothing, so the metric they care about should lead. The chosen entry is called the headline metric.